**Schemas are cached; prompts and outputs aren't**

Keep protected health information (PHI) out of JSON schema definitions sent to Claude on `/v1/messages`. The schema is the single item cached, lasting up to 24 hours since it was last used, which earns a qualified "Yes" for zero data retention (ZDR) alongside HIPAA eligibility. These rules belong to structured outputs, and they extend to strict tool use, set on a tool like this:

```
strict: true
```

With Claude Fable and Claude Mythos models, structured outputs are turned off when a customer-managed key is used under Enterprise Frontier Safeguards ZDR (beta).